The text after `/project/` in a claude.ai Project's address identifies the Project for Claude Code usage reports. It may be an ID beginning with `chan_`, copied up to any question mark and supported from Claude Code v2.1.318, or it may be a UUID. Given `https://claude.ai/project/4b1d7e2a-9c3f-4e8a-b6d1-2f5a7c9e0b13`, a user who wants that Project as their personal default puts the UUID in the `attributionProject` key of `~/.claude/settings.json`:

```json
{
  "attributionProject": "4b1d7e2a-9c3f-4e8a-b6d1-2f5a7c9e0b13"
}
```